`/rooms/content/digital_signage/playlists` holds the Digital Signage library playlists in the Zoom Rooms Content API, as listed by the Zoom plugin for Claude (anthropics/knowledge-work-plugins). `GET` lists playlists and `POST` adds one. A playlist at `/{playlistId}` can be fetched, updated with `PATCH` or deleted. Two subpaths use `GET` and `PUT`: `/contents` for the playlist's content items and `/rooms` for its published rooms.

```
GET, POST            /rooms/content/digital_signage/playlists
GET, PATCH, DELETE   /rooms/content/digital_signage/playlists/{playlistId}
GET, PUT             /rooms/content/digital_signage/playlists/{playlistId}/contents
GET, PUT             /rooms/content/digital_signage/playlists/{playlistId}/rooms
```